A city's pothole-reporting system has a Ruby web form, a PHP kiosk, and a Go text-message service. Each chats with residents through `claude-sonnet-4-6` and needs a street, a size, and an urgency as usable fields rather than prose.

All three use message threads, which keep the conversation on the server and are in beta (header `message-threads-2026-08-12`). The thread's SDK helper returns parsed structured output, but each language exposes it differently:

- **Ruby:** pass `output_config: {format: MyModel}` to `thread(...)`, then read `reply.parsed_output`.
- **PHP:** when `outputConfig` names a model class, `send()` sets `parsed` on the reply's text blocks.
- **Go:** `Send` unmarshals the reply into the struct that `Params.OutputConfig.Format.Schema` points to.

In every case the format goes in when the helper is created. If the city later wants another field partway through a chat, a later turn of that thread can't switch formats.